Every subdirectory of the repository that a build engineer maintains has its own build command, and the oldest code is scattered across folders with no common parent. He doubts that any coding assistant has been used on something this untidy.

Anthropic reported otherwise in its May 14, 2026 article "How Claude Code works in large codebases." At that date, it said, Claude Code was running in production across multi-million-line monorepos, decades-old legacy systems, distributed architectures spanning dozens of repositories, and at organizations with thousands of developers. The article names both of his problems as challenges that these environments present and that smaller, simpler codebases don't: build commands that differ across every subdirectory, and legacy code spread across folders with no shared root. Anthropic's guidance describes the patterns it observed leading to successful adoption of Claude Code in such settings.